When a rejected job applicant writes back angrily, the choice of whether to answer at all belongs to the owner, so Claude is instructed to present the reply and prepare no automatic draft. An applicant with more qualifications than the role needs is also passed to the owner with a flag, because that alone is not grounds for rejection and calls for a conversation. Anthropic lists both among the special cases in the hiring-screener skill of its Small Business plugin.